A legal-research firm has an agent that reviews hundreds of contracts in bulk, and its dashboard shows only a spinner while the job grinds on. The developer wants to show real progress but cannot see the workflow itself or the agent's calls that start and manage it.

In a Claude Managed Agents multiagent session (beta, header `managed-agents-2026-04-01`), such a bulk job is a dynamic workflow run, and the client follows it through seven event types:

- `workflow_run.created`
- `workflow_run.status_running`
- `workflow_run.status_idle`
- `workflow_run.status_ended`
- `workflow_run.error`
- `workflow_run.phase_started`
- `workflow_run.phase_ended`

Each one has a `workflow_run_id` field, so the dashboard can keep one record per run and update it as events arrive. The events appear on the primary thread's stream, and listing the session's events returns them too. They have no webhooks, so the dashboard reads the stream or the list.